Commit messages such as "fix bug" have cost Rafael's team hours, since nobody remembers months later what actually broke. When a colleague proposes letting an AI repair production errors, Rafael worries about receiving code changes with no reasoning attached.

The automated debugging workflow with Claude, a daily GitHub Action that reads CloudWatch logs and proposes fixes, documents its work. Each fix comes with a detailed explanation of what went wrong and how it was resolved. In the Claude with Amazon Bedrock course, Claude repairs a chatbot whose production configuration contained a mistyped model ID. The resulting pull request has three sections, "Error", "Root Cause" and "Fix Implemented", and gives the corrected model ID in `lib/ai/providers.ts`. Rafael can read such an explanation alongside the code change and verify the fix before he merges the pull request.